**Questions and answers: Claude agents in Notion**

*How many Claude agents did Notion's customers create early on?*
About 18,000 existed three weeks after Notion launched External Agents, its feature built on Anthropic's Claude Managed Agents. Product manager Eric Liu put their activity at about 140,000 steps. Notion had done very little marketing, he said, and was pleasantly surprised by how quickly usage grew.

*Why do the agents carry Claude's name?*
Claude Managed Agents can be implemented as Claude-branded agents in a product, as an unbranded engine behind a team's own agent, or as internal agents. Notion went Claude-branded. Liu explained that Notion's vision is to be the command center for agents, letting teams use their favorite agent natively, and that "people trust the intelligence of the model and the experience."

*What time saving did Notion report?*
Liu said 12 hours of prototyping work collapsed into about 20 minutes, even with the early prototype. On one occasion he dragged about 30 tasks to start on Notion's task board, left for a snack, and found every prototype made on his return. He and a teammate then refined the output in Notion.

*Does a single agent do all the work?*
Notion set up a separate Claude agent per stage: investigating, planning and building. Permissions, contexts and automations can differ for each. Liu noted that the review agent has a few managers, whereas the investigator agent can have many.

*Is this only useful for coding?*
Liu does not think so. He regards all agents as basically coding agents underneath, and says that turning knowledge into an artifact such as a PDF or slides follows roughly the workflow that works well in coding. He sees that workflow spreading to the rest of knowledge work.